**`http://127.0.0.1/gateway-sign-in/callback` in Microsoft Entra ID**

`http://127.0.0.1/gateway-sign-in/callback` is the redirect URI that Claude Code in the terminal needs when Microsoft Entra ID is the identity provider for sign-in to a gateway, to an Amazon Bedrock proxy, or with in-app Workforce Identity sign-in. An admin adds it under **Mobile and desktop applications**, in the application registered for the same sign-in in Claude Desktop. If the portal refuses the address, the admin adds it in the app manifest instead, as a redirect URI for a public client (mobile and desktop).